A billing operations manager knows that payment rules differ from one quarter to another. When a screen says that a claim broke a rule, she asks which edition of the rulebook was used and where it is stored.

The fraud-detection skill in Anthropic's anthropics/healthcare repository versions its reference data by date-of-service quarter. `scripts/fetch-reference.js` fetches the public rule data, and `scripts/reference-data.js` loads it from `$CLAUDE_HEALTHCARE_DATA/fraud-detection/data-cache/reference/`. It covers NCCI/MUE, the OIG's LEIE, PFS and CMS enrollment. Detectors, the scripts that screen claims, cite against `reference/<quarter>/reference.duckdb`.

The fetch is needed only on a first run or for a new quarter, and it takes the quarter as an argument:

```bash
node "${CLAUDE_PLUGIN_ROOT}/skills/fraud-detection/scripts/fetch-reference.js" 2026q3
```

It requires `unzip` and `pdftotext` on PATH and real network egress.